**Humantic AI: an overview of the Claude plugin**

Humantic AI is a plugin in the Claude marketplace, made by Humantic AI, Inc. Its listing describes it as "Buyer intelligence for sellers." The plugin connects Claude to Humantic AI for four kinds of work: account research, people research, buyer signals and personalized email.

The plugin has two kinds of parts. The first is a connector, named Humantic AI, which connects to mcp.humantic.ai. The second is a set of seven sales skills that use that connection, each aimed at one selling task:

- buyer-read
- buying-committee
- expansion-play
- meeting-prep
- prospecting
- pursuit-plan
- sales-email

The prospecting skill shows how narrowly each task is drawn. According to the listing, it builds a short list of accounts and people for a seller to work this week. The list is ranked, and every name on it comes with a specific reason to reach out. A seller would use it for a question such as "who should I prospect this week".

The marketplace shows a developer tier for the plugin, and the tier for Humantic AI is Verified. Verified plugins come from developers whose identity Anthropic has verified. The label is therefore a statement about who the developer is, in this case Humantic AI, Inc.